**Q: Revenue charts in initiating-coverage: which model tabs?**

Two tabs of the Task 2 financial model. In Task 4 (Chart Generation) of the initiating-coverage skill, part of the equity-research plugin in the anthropics/financial-services repository, chart_02 Revenue Growth reads the Revenue row on the Income Statement tab. The two breakdown charts use the Revenue Model tab instead: chart_03 Revenue by Product takes the product breakdown, and chart_04 Revenue by Geography takes the geography breakdown. Both chart_03 and chart_04 are marked mandatory, making them two of the four charts that the workflow calls non-negotiable. chart_02 is one of the 25 required charts but is not among those four.